**A rejected block from earlier in the conversation**

While writing a troubleshooting wiki for his lab's analysts, a bioinformatics lead wants to explain an error that a colleague once pasted into chat and that nobody has seen lately:

```text
API Error: 400 ... Invalid `data` in `redacted_thinking` block
```

In Claude Code, this message means the Claude API refused the request because an earlier turn in the conversation history carried a `redacted_thinking` block that the API couldn't accept.

From v2.1.282, Claude Code handles the refusal itself. It leaves the conversation's earlier thinking out of the request and retries once, so the session continues and the analyst never sees the error. The wiki entry can note that versions before v2.1.282 kept the refused block, so every later turn failed with the same message, and that `/clear` starts a conversation without the block if the error persists.